Far more people wanted to attend Code with Claude in person than Anthropic had expected, by the company's own account. So that more of them could have access to the event experience, Anthropic put a second day on the calendar just for independent developers and early-stage founders. That added day was named Code with Claude: Extended, and in London it fell on 20 May 2026.